Mocked responses are all that a payroll-form reader has for its "bad JSON" branch, and the team wants a real failure from the Claude API. With structured outputs, models later than Claude 5.5 can stop with `schema_enforcement_failed` when a response doesn't match the schema, but that is too rare to wait for.

An impossible schema triggers it on purpose. Send this as a raw JSON schema, with a short prompt, to a model that returns the stop reason:

```json
{
  "type": "object",
  "properties": {
    "next": { "$ref": "#" }
  },
  "required": ["next"],
  "additionalProperties": false
}
```

Every object must contain another one, so no JSON can match. Recursive schemas aren't supported. The API accepts this one, but it should be used only for this test. Set `max_tokens` to at least 1,024, and expect to be billed as for any request.